**Welcome note: your first Managed Agents session on our team**

Hi Dana,

Our Claude Managed Agents definitions live as files in the repo, and we sync them with `ant apply`, a command of Anthropic's `ant` CLI. That command writes each resource's ID into `claude-lock.json` under `resources`, and every key is the file path spelled the way the apply plan prints it, leading `./` included. You never need to ask anyone for an agent ID:

```sh
AGENT_ID=$(jq -r '.resources["./agents/summarizer.md"].id' claude-lock.json)
ENV_ID=$(jq -r '.resources["./environments/cloud.yaml"].id' claude-lock.json)
```

You can also make a throwaway agent with `ant beta:agents create <<'YAML'` and revise it with `ant beta:agents update --agent-id ... --version N`. If you go that way, write the ID down, because keeping it is your job.

A session is one run of an agent in an environment. Create it, give it a message, and read what came back. The `beta:` prefix sets the right `anthropic-beta` header for you.

```sh
SID=$(ant beta:sessions create --agent "$AGENT_ID" --environment-id "$ENV_ID" --title "Task" --transform id -r)
ant beta:sessions:events send --session-id "$SID" \
  --event '{type: user.message, content: [{type: text, text: "Summarize X"}]}'
ant beta:sessions:events list --session-id "$SID" --transform 'content.0.text' -r --format json
```

These three commands don't show you the work live. For that, the event stream must already be open when you send.

Once a session exists, look at it by handing its ID to `connect`, which takes no other argument:

```sh
ant beta:sessions connect "$SID"         # terminal view
ant beta:sessions connect "$SID" --web   # Console session viewer, served locally
```

While you are learning, add `-v` (`--verbose`) to the terminal form. It opens with detail expanded, so you see tool inputs and results, token usage and status events right away. Ctrl+O switches that detail off and on.